**Deleting isn't editing, is it? Our coding agent on Claude Mythos 5.1 blanks out stale tool output after ten turns.**

For preserved thinking, it is an edit. Claude Mythos 5.1 ties each `thinking` block to every message before it through the block's `signature`, and the Claude API requires those messages to come back as they were sent. Trimming an old tool result later changes that history, so the thinking blocks after the trimmed result become invalid. Two other removals behave the same way: a per-turn reminder that is injected and then stripped, and media that a size cap drops. In each case the outcome is lost reasoning after the edit point (`drop_block`) or a failed request (`error`).